`DROP DATABASE <database>_restored;` clears away the second database after a backup load fails in a Kubernetes restore of self-hosted Claude Managed Agents. Fix the cause of the error, run the statement, and then repeat the steps that create the database and load the backup.

```sql
DROP DATABASE <database>_restored;
```

Docker Compose needs no separate drop. Its load command opens with `DROP DATABASE IF EXISTS ${POSTGRES_DB}_restored`, so once the cause is fixed you run that command again.